**Bookmarks and Collections Compared in the Unsplash Plugin for Claude**

The Unsplash plugin in the Claude marketplace is for finding and using free, high-quality HD images from Unsplash. Its own listing positions it as a visual companion for making websites, blog posts, presentations and more. Its tool names refer to two places where an asset can be added: bookmarks and collections. The table sets the tools for each side by side, grouped by the action in the name.

| Action | Bookmarks | Collections |
|---|---|---|
| Create | no tool listed | `create_collection`, `create_collection_from_bookmarks` |
| Add an asset | `add_asset_to_bookmarks` | `add_asset_to_collection` |
| Retrieve | `get_bookmarks` | `get_collection`, `get_assets_from_collection` |
| Update | no tool listed | `update_collection` |
| Remove an asset | `delete_asset_from_bookmarks` | `delete_asset_from_collection` |
| Delete | `delete_bookmarks` | `delete_collection` |

Bookmarks have four tools in all. Collections have six management tools covering creation, updating, deletion and the adding and removing of assets. One name spans both columns: `create_collection_from_bookmarks` is a collection tool that takes bookmarks as its starting point.

Retrieval is also broader for collections. Besides `get_collection` and `get_assets_from_collection`, the plugin offers `get_featured_collections`, `get_related_collections` and `get_user_collections`, none of which has a bookmark counterpart. One further retrieval tool, `get_current_user`, mentions neither bookmarks nor collections.

The add and remove operations are the closest parallels. Each side has an `add_asset_to_` tool and a `delete_asset_from_` tool, differing only in the final word.